Suppose a developer wants several candidate speedups timed against the live Claude API. Approving each benchmark separately is unnecessary, because a single approved budget pays for the whole set of runs inside it. Without that approval no money is spent at all, whether the developer said no or never replied, and the analysis proceeds from estimates alone. This is how spending is handled in the `/claude-api latency-optimize` workflow.